A solo developer building a podcast-notes tool has just installed the Claude Platform command-line tool. He has been typing guessed command names to find out which parts of the Claude API he can reach from the terminal, and keeping the ones that work in a text file.

The `ant` CLI can produce that list locally:

```bash
ant --help
```

This prints the full list of API resources the CLI exposes. Each is used in the pattern `ant <resource>[:<subresource>] <action> [flags]`, as in `ant models list`. Resources in beta, including agents, sessions, deployments and environments, live under the `beta:` prefix.

Every resource the CLI exposes is also documented in the API reference, which covers endpoint-specific parameters, request fields and response schemas. He can find a resource's name with `ant --help` and then read its details there.